**Q: First time doing this. Apart from the server itself, what should I gather before I fill out the Connectors Directory submission?**

Claude's Connectors Directory needs four listing materials for a connector:

- a documentation URL
- a privacy policy URL
- a support contact
- an icon

If your server is an MCP App, meaning a remote MCP server that surfaces interactive UI, add carousel screenshots for the directory listing. Those are 3–5 PNG images, each at least 1000px wide.

Collect everything before you open the developer portal at claude.ai/directory/manage, where you select **Submit new** and choose **MCP connector**. Your documentation should give clear setup and usage instructions, which every connector in the directory is required to provide.